**Do I have to choose between Claude reasoning between tool calls and Claude writing status notes between tool calls?**

You don't. These are two related but distinct features. Interleaved thinking is reasoning that happens between tool calls. Progress updates are short notes for the person watching the agent, covering what was found and what comes next, and they aren't reasoning. One response from a model that supports progress updates, such as Claude Opus 5.6, can contain interleaved thinking alone, progress updates alone, or both.

To show the notes without the reasoning on the Messages API, set `thinking.display` to `"updates"` and send the `thinking-display-updates-2026-08-18` beta. The update blocks then carry text, while the reasoning blocks stay empty. If you want the reasoning on screen too, show a summary of the thinking instead.